A volunteer coordinator at a food bank wants a small script to post shift reminders in the group's Zoom chat, and she wants them to appear under her own name. Her nephew, who writes code, looks for a starting point.

He finds one in the Zoom plugin, a partner-built Claude plugin for planning, building and debugging Zoom integrations, kept in the GitHub repository anthropics/knowledge-work-plugins. Its team-chat skill includes an example titled "Send Your First Message", stored at `partner-built/zoom-plugin/skills/team-chat/examples/send-message.md`.

The example covers the Zoom Team Chat API, where messages are sent as the authenticated user. That fits the request: if the coordinator is the authenticated user, the reminders are sent as her. The example gives the endpoint, `POST https://api.zoom.us/v2/chat/users/me/messages`, along with a minimal JSON payload and a short list of common pitfalls.